Rendering a semester's lecture recordings into searchable study guides takes longer than a normal tool call allows, so a developer at an online course company built a workaround. Her agent submits a job, then keeps calling a "done yet?" tool and does nothing else.

Claude Managed Agents (beta, header `managed-agents-2026-04-01`) covers this case with MCP Tasks. An MCP Task is an MCP tool call that the MCP server runs as a long job, and it can last longer than the usual time limit for an MCP tool, up to 24 hours. While it runs, the agent is free to draft quiz questions, and the script that made the call receives the result when the task ends.

Her session must have async tools, and the MCP server must support the MCP Tasks extension and protocol version `2026-07-28`.